`videosdk-zoom-ui-toolkit.css` is the stylesheet of the Zoom Video SDK UI Toolkit, and `destroy()` is its cleanup method. The Zoom plugin's pre-built video UI guide flags both as common gotchas. An app must import the CSS file or the UI will be unstyled, and it must always call `destroy()` on unmount to prevent memory leaks. In the guide's React example, the cleanup function closes the session and then destroys the toolkit, which is held in `uitoolkitRef`.

```typescript
if (uitoolkitRef.current && containerRef.current) {
  uitoolkitRef.current.closeSession(containerRef.current);
  uitoolkitRef.current.destroy();
}
```